The Compliance API is only partly available to a linked Claude Console organization with Enterprise Frontier Safeguards while its Claude Enterprise parent organization has the Compliance API off. The credential must be restricted to the linked organization, and only these endpoints work:

| Feature | Endpoints |
| --- | --- |
| Activity Feed, including Access Transparency events | `GET /v1/compliance/activities` |
| Transparency log | Those under `/v1/compliance/transparency_log/` |
| Safety Cases and Safety Notices | Those under `/v1/compliance/review/cases` and `/v1/compliance/review/notices` |
| Flagged messages | `GET /v1/compliance/review/items/{item_id}` |